**Side by side: two marketplaces holding a plugin with the same name**

A Claude Enterprise organization can have a plugin called `style-guide` in two places, because a plugin's name has to be unique only inside its own marketplace. A marketplace is a container of plugins that has an owner (the organization, or one member for a personal marketplace) and a source. Here the organization owns both.

| | First marketplace | Second marketplace |
| --- | --- | --- |
| Source | `manual` | `github` |
| How plugins arrive | Uploaded in claude.ai or through the Plugins API | Synchronized from the connected repository |
| Upload accepted | Yes | No |
| Delete through the API | Yes | No |

The first is the library marketplace. A developer called `POST /v1/organizations/plugins` without naming a marketplace, and uploads of that kind go to the library marketplace, which is organization-owned and `manual`. It did not exist until that first upload created it. API uploads work there because the organization owns it: plugins in a member's personal `manual` marketplace are uploaded in claude.ai.

The second mirrors a repository. An upload or an API delete would be undone by the next synchronization, so neither is possible. To change or retire this `style-guide`, edit the Git repository that the marketplace's owner connected. The sources `gitlab` and `public_git` follow the same rule.

Versioning is common to both. An API upload, an upload in claude.ai and a Git synchronization each produce a new version that cannot be altered afterward. Each plugin carries `latest_version_id` for its newest version and `served_version_id` for the version that members receive. While `served_version_pinned` keeps its default of `false`, the served version normally follows the newest one.